Ravi, a data analyst, has asked Claude Code to pull a table from a public statistics page. A prompt titled "Claude wants to use your browser" interrupts, and he worries that setting things up means abandoning the task and retyping his request.

The task carries on. The prompt means Claude Code doesn't detect the Claude in Chrome extension, which gives it browser tools. Choosing "Install extension" opens the extension's install page in his browser and starts a guided setup. After Ravi adds the extension and it connects, he selects "Continue with browser tools", and Claude resumes the task in his browser.

If he prefers to set up browser tools later, he can add the Claude in Chrome extension himself and run this in his shell:

```bash
claude --chrome
```